**Q: Our style guide says "connection errors always go at the bottom of the handler" for all Claude API code. Does that rule hold across languages?**

It holds for Python but breaks TypeScript. In the Anthropic Python SDK, `APIConnectionError` is a sibling of `APIStatusError`, so `except anthropic.APIConnectionError` can safely come last, after `except anthropic.APIStatusError`.

In the TypeScript SDK, `APIConnectionError` is a subclass of `APIError`. An `APIError` check placed earlier would match network failures first. The order there is `NotFoundError`, `RateLimitError`, `APIConnectionError`, `APIError`:

```typescript
if (err instanceof Anthropic.NotFoundError) {
  // 404
} else if (err instanceof Anthropic.RateLimitError) {
  // 429
} else if (err instanceof Anthropic.APIConnectionError) {
  // network failure
} else if (err instanceof Anthropic.APIError) {
  // other API errors
}
```